**Driving Resumable Messages by hand**

Resumable Messages (Claude API, beta) is resumed manually by sending the same request again with two additions: an assistant message holding the complete blocks, and the resumption token in the `resumption` field. If that request pauses too, the application adds the new blocks and sends the new token. A `stop_reason` of `end_turn` marks the turn as finished. Output that is large compared to `max_tokens` or the server timeout can require several resuming requests.